**How the Claude for Legal Repository Is Organized**

Anthropic's Claude for Legal repository (anthropics/claude-for-legal) places twelve plugin directories at its top level: `commercial-legal`, `corporate-legal`, `employment-legal`, `privacy-legal`, `product-legal`, `regulatory-legal`, `ai-governance-legal`, `ip-legal`, `litigation-legal`, `legal-clinic`, `law-student` and `legal-builder-hub`. The plugin registry is the file `.claude-plugin/marketplace.json`.

All plugin directories share one shape. Each has a `.claude-plugin/plugin.json`, a `README.md` and a `CLAUDE.md`, which is a template practice profile that `/<plugin>:cold-start-interview` fills in. The `skills/` folder holds the skills, and each skill is a slash command of the form `/<plugin>:<skill>`. Two folders appear only when the plugin has something to put in them: `agents/` for scheduled agents and `hooks/` for pre- and post-tool hooks.

Partner work is kept apart in `external_plugins/`, whose plugins are built by partners and maintained by their vendors. One of them is `cocounsel-legal` from Thomson Reuters, which provides Westlaw Deep Research via the CoCounsel Legal MCP.

Deployment as Claude Managed Agents has its own directory, `managed-agent-cookbooks/`, with one subdirectory per scheduled agent: `diligence-grid`, `docket-watcher`, `launch-radar`, `reg-monitor` and `renewal-watcher`. The cookbooks cover `agent.yaml`, leaf-worker subagents, steering-event examples and per-agent security notes.

Finally, `scripts/` holds five files: `deploy-managed-agent.sh`, `validate.py`, `orchestrate.py`, `lint-tool-scope.py` and `test-cookbooks.sh`.